**I'm new to this. Apart from deamidation and oxidation, what else in the plain sequence does Binder Gauntlet flag, especially around cysteines and the start of the protein?**

The developability reference of Anthropic's Binder Gauntlet skill flags free cysteine, seen as an odd Cys count or an unpaired Cys in the model, because of scrambling and dimerisation. Q or E at position 1 is flagged for pyro-Glu formation. The N-terminal Met is retained unless residue 2 is small (G, A, S, C, T, P or V), and this affects the actual N-terminus of a product made in E. coli. Runs of 4 or more consecutive identical or same-charge residues, and SEG-style low-complexity sequence, are flags for expression and non-specific binding.